**Q: I work on the business side, not in our legal department, but I deal with contracts a lot. Am I right that the LinkSquares plugin for Claude is aimed at people like me as well as lawyers?**

Yes. The LinkSquares listing on the Claude marketplace describes the plugin as "purpose-built for legal and business teams," so both groups are named as its audience. According to the same listing, LinkSquares helps those teams move work forward faster with trusted contract data and AI-powered workflows, directly within Claude. That benefit is the listing's own claim about the product. The work that it describes covers creating agreements, managing legal requests and searching a contract repository.